# Tutorial: growing a `fallbacks` entry one field at a time

This tutorial builds a list for server-side fallback, which retries a refused request on another Claude model. It needs the beta header `server-side-fallback-2026-07-01` and runs on the Claude API or Claude Models on Google Cloud (Anthropic managed), both in beta. A platform that doesn't take the field answers with the 400 `fallbacks: Extra inputs are not permitted`, and client-side fallback is the route there.

**Step 1: pick a target.** Call `GET /v1/models/{model}` with the beta and read `allowed_fallback_models`. Choose a model you can access. The requested model cannot be its own fallback.

```json
{ "fallbacks": [{ "model": "<permitted-model>" }] }
```

**Step 2: add an override.** Besides `model`, an entry accepts `max_tokens`, `output_config`, `speed` and `thinking`. Anything that only the request can set is rejected with a 400 and must come out of the entry.

```json
{ "fallbacks": [{ "model": "<permitted-model>", "max_tokens": 2048 }] }
```

**Step 3: send it and read any error.** The request is validated with the entry's settings applied. If the result doesn't suit that model, a 400 explains the change in `{reason}`:

```text
the effective fallback request for '{entry}' is invalid with `fallbacks[].{field}` overridden: {reason}
```

**Step 4: check effort and thinking.** If fallback answers appear to disregard either setting, put the field on the entry. A value the fallback model doesn't support becomes that model's default without an error.

**Step 5: extend the list.** Up to three entries are allowed, each for a different model.